The cowork-plugin-customizer skill's search-strategies reference, published in Anthropic's knowledge-work-plugins repository, names two products in its query for identifying an organization's CRM (customer relationship management system):

```
"Salesforce" OR "HubSpot"
```

Deal mentions and customer record links are what the reference says to look for. CRM is the last of its six tool-name categories for gathering context during plugin customization.